Spot checking 10-15 key numbers is how an initiation report's Word document is verified against its Excel financial model. The two files have to agree exactly on revenue, earnings per share (EPS), margin percentages, valuation figures, price target and every projected year. This rule is flagged CRITICAL under the heading Cross-File Consistency in the quality checklist of the initiating-coverage skill, which belongs to the equity-research plugin in anthropics/financial-services.